While a university developer's script creates many Zoom accounts in a row, Zoom begins answering that it is receiving too many requests. The guide "Backend Automation with Server-to-Server OAuth" in the Zoom plugin for Claude handles rate limits with a wrapper called `retryRequest`, which makes up to 3 attempts by default. An HTTP 429 response, the rate-limit status, triggers a wait with exponential backoff before the next try: `Math.pow(2, i) * 1000` milliseconds, which doubles each round. Any other error is rethrown at once.

```javascript
const retryRequest = async (fn, retries = 3) => {
  for (let i = 0; i < retries; i++) {
    try {
      return await fn();
    } catch (error) {
      if (error.response?.status === 429) {
        await sleep(Math.pow(2, i) * 1000);
        continue;
      }
      throw error;
    }
  }
};
```

Rate limit details are in the plugin's `zoom-rest-api` skill.